triage-replies handles incoming responses in Meerko, the outbound email plugin on the Claude marketplace. The listing gives it two tasks: it sorts new replies by intent, and it drafts answers for the user to approve. It uses the Meerko MCP (Model Context Protocol) server. The approval step fits the plugin's stated default, under which every email waits for the user's approval.